`applied_edits` lists the context edits that the Claude API made to a request, with statistics on what was cleared. It lives inside the response's `context_management` object and belongs to context editing, a beta feature. Its location depends on the response mode. A non-streaming message has `context_management` at the top level, next to `content` and `usage`. A streaming response delivers it in the final `message_delta` event.